Consider a chat that has a tag value and is then moved into a project with no value for that tag. Its usage in the project is reported without a value by Claude Platform's Usage and Cost Analytics API (beta header `analytics-usage-cost-2026-08-24`), despite the value the chat had earlier, and sessions behave the same way. Usage that took place in a project but lacks a recorded project gets no value either. In a report that includes chat and session tags, both show up as a `null` `tags.claude_apps` value.